Hana added a tool of her own to an agent, one that her app carries out itself. The session paused on the call, so she reused the code that answers shell-command approvals, and the API replied with a 400 error.

In Claude Managed Agents, custom tools take a result, never a confirmation. A confirmation answers a tool whose permission policy is `always_ask`, such as `bash` in the assistant-ui quickstart of anthropics/claude-quickstarts:

```json
{ "type": "user.tool_confirmation", "tool_use_id": "sevt_...", "result": "deny",
  "deny_message": "Not on this box." }
```

Sending `user.tool_confirmation` for a custom tool is a 400. Hana's app should do the tool's work and send a `user.custom_tool_result` so that the agent continues. The quickstart's `show_chart` tool follows this pattern: after the card draws the chart, the app replies "Rendered to the user in the chat."